Fatima leads a documentation team and defined a Claude Code subagent, a helper agent separate from the main conversation, for editing work. Over months she listed forty of the team's skills in its definition, one of them twice by accident. After an update, she sees that not all of them are loaded when the subagent starts.

This follows from a change in Claude Code 2.1.295 (October 8, 2026): subagents preload at most 32 skills from the `skills` field, and each skill is preloaded once. Her duplicate entry is not loaded a second time, and skills beyond the cap are not preloaded.

The remaining skills stay reachable if the subagent has the Skill tool, with which it can still invoke the rest. Fatima either trims `skills` to the 32 that matter most or makes sure the subagent has the Skill tool.